People who build slide decks in PowerPoint, Google Slides or another presentation format and want design help from Claude can find a plugin for that work in the Claude marketplace. By its own listing's count, the plugin bundles 23 original skills for presentation design. It appears under the name Presentations & Slides Design - Automations.app.